**Q: I've always avoided `low` effort for anything involving code because I assumed quality falls apart. Does that still hold for Claude Fable 5.2?**

That assumption deserves a retest. On coding evaluations, Claude Fable 5.2 at `low` effort outperforms past models at `low`. In Anthropic's testing, its scores came close to those Claude Fable 5.1 reached at higher effort.

`low` fits quick back-and-forth exchanges, tasks that are well specified, and high-volume workloads. Subagents that need to be both intelligent and fast are one example. For agentic work, keep in mind that Claude Fable 5.2 is more likely to stop early at lower effort, so add system prompt text telling it to finish the whole task, and confirm quality with your own evals.